**Getting guided diagnosis for a self-hosted Claude Code runner**

To troubleshoot a self-hosted runner with Claude's help, you can open an interactive Claude Code session that already has the runner's logs and state attached. How much it sees depends on the host's sign-in. After `claude auth login`, it can query your environment, runners and queued sessions. Otherwise, as with API key authentication, it gets only the local health endpoint, metrics and, provided the runner was launched with `--log-file`, the runner's log. Self-hosted environments are a public beta on Team and Enterprise plans. The subcommand to run on the runner host is `doctor`:

```bash
claude self-hosted-runner doctor
```